**When to use payroll-prep**

payroll-prep, a skill in Anthropic's small-business plugin, is meant to be used whenever payroll comes up at all. Its description lists sample requests including "run payroll," "check the timecards," "did everyone clock out" and "why is payroll so high this week." It is also intended to come after another skill, cash-flow-snapshot, when the owner is worried about whether payroll clears.